**What a shared Claude plugin looks like to its recipient**

A shared plugin in Claude is one that a member of a Team or Enterprise organization has given to you through **Share**. You see a notice in claude.ai that the person shared it, and the plugin is listed among your plugins. You can view it, turn it on or off, and use it. You can't change anything in it. It stays in your list for as long as the sharer keeps sharing it with you.